**Q: Beyond Pólya, which contest tricks does math-olympiad list?**

A: The solver heuristics file in Anthropic's math-olympiad plugin has a group of olympiad-specific moves, including these:

- **Invariant:** for a process such as a game, transformation or iteration, find what is preserved, like parity, a sum, or a product modulo something.
- **Extremal:** take the largest, smallest or leftmost object, because extremal choices often have extra properties that generic ones lack.
- **Double count:** count the same thing two ways, such as incidences, edges or sums over pairs.
- **Coloring / parity:** 2-color the objects so the claim becomes a parity statement.
- **Smoothing / adjusting:** for inequalities, move two variables closer together or further apart, see whether the expression increases or decreases, and extremize.